A TypeScript developer is writing a desktop app in which people choose any folder and ask questions about it. He can't know what configuration those folders carry, and he doesn't want the app to start their hooks or servers.

With the TypeScript Agent SDK, he passes the folder in `cwd` and sets `settingSources` to `["user"]`:

```typescript
import { query } from "@anthropic-ai/claude-agent-sdk";

for await (const message of query({
  prompt: "What files are here?",
  options: {
    cwd: "/path/to/untrusted-project",
    settingSources: ["user"],
  },
})) {
  console.log(message);
}
```

The session works in the chosen folder but skips its settings, hooks, and `.mcp.json` servers. User-level hooks and MCP servers of the account running the process still run there. Claude can still read the folder's files and be influenced by them, so untrusted contents also call for isolation technologies.